**The EFS stack is already gone, so a cleanup job with full S3 rights should be able to clear `safeguards-data/slab/`, correct?**

Not yet. Deleting the CloudFormation stack for an Enterprise Frontier Safeguards (EFS) customer-held Amazon S3 bucket leaves the bucket policy in place, and the policy still contains this deny:

```yaml
- Sid: NobodyHardDeletesSlabVersions
  Effect: Deny
  Principal: "*"
  Action: s3:DeleteObjectVersion
  Resource:
    - Fn::Sub: "${RetentionBucket.Arn}/slab/*"
    - Fn::Sub: "${RetentionBucket.Arn}/safeguards-data/slab/*"
```

The principal is `"*"`, so your job is refused like any other caller. As long as the statement stands, no request can permanently delete a version under `slab/` or `safeguards-data/slab/`. Lifecycle rules are unaffected and keep removing versions. To empty the bucket, take `NobodyHardDeletesSlabVersions` out of the policy first, then run the cleanup.